**When the Claude Code advisor fits**

The advisor, a deprecated Claude Code tool that lets Claude consult a second, typically stronger model, fits long, multi-step tasks in which most turns are routine but the quality of the plan determines the outcome. Large refactors, debugging sessions where an error keeps recurring, and tasks that should be independently checked before Claude declares them done are typical cases. It adds less value on short tasks with little to plan, or on work where every turn needs the strongest model. For those, switch the main model instead.